Accuracy of 90-95% was what Anthropic reported on December 6, 2023 for Claude 2.1 on the Yahoo/Viaweb example, where the answer is a single sentence that belongs in Paul Graham's Viaweb essay. Anthropic used the figure to show that its prompting approach improved performance on sentences that fit their context, as well as on injected ones. The approach was to start the response with "Here is the most relevant sentence in the context:".